**Q: Writing an MCP server in Python. Do I still need to author a JSON schema for each tool?**

No. With the Python SDK for the Model Context Protocol (MCP), you define a server's tools using decorators instead of writing JSON schemas by hand. Alongside the decorators, you use type hints and `Field` descriptions when implementing the tools. For example, tools for reading and editing documents in a document management server are built this way, in ordinary Python with decorators, type hints, and `Field` descriptions. Claude Academy's course "Introduction to Model Context Protocol" teaches this approach when you build your first MCP server with tools.